# Annotated claims: restoring the fine print to a Claude cost slide

A draft slide about Claude Platform costs makes five short claims. Each needs conditions from Anthropic's measurements added back.

**"Upgrading saves 87%."** That is the upper bound per solved task on a coding benchmark; typical workloads saved up to 40%. Two upgrades cost more in some tests. SWE-bench Pro and Terminal-Bench 3 showed no loss and a gain on most upgrades, but Claude Fable 5.2 scored lower on one research benchmark. A prompt audit against the current model saved 14% on both upgrades tested, ran faster through fewer tool rounds, lost no quality and gained on one.

**"Subagents save a third."** This applies to work exceeding one context window, with an orchestrator delegating to the next model down, compared with its own model alone at default effort. Up to 25 subagents ran at a time with no measurable loss. Routine work needs measuring first.

**"Start with a second model."** Advisor and orchestrator come late, after caching, trimming, tool search, code execution, the Batch API, prompt audit, upgrade, effort and output-length settings. Fast mode alone follows them.

**"Output settings cut cost."** Asking for shorter answers did: about 13%, from 39% fewer output tokens, faster and without quality cost. Raising `max_tokens` saves nothing. At 64,000, cost per solved task did not rise and latency was neutral; one coding benchmark solved up to 57 points more tasks and another gained nothing.

**"Automated search finds 61%."** On tau2-bench retail with earlier models, one search moved from Claude Opus 5 to Claude Sonnet 5 at `low`, within 2 points. It cleared the preset band by a fraction of a task, missed its own stricter floor, and gained nothing durable from prompt edits. A second search, from the lower-cost model at default effort, kept nothing.